Software built on Claude might need an update from time to time just to keep running, because the model it calls may not stay available. Safer and more capable Claude models keep launching, and Anthropic needs capacity for those new releases. Its current way of ensuring that capacity is to deprecate older models and then withdraw them from use, a regular process that Anthropic calls retirement.